Marit runs IT for a logistics company on a Claude Enterprise plan. A dispatcher wants to upload a route-planning skill from an outside vendor, and Marit's first idea is to open the file in a throwaway account, because she doesn't want a possibly hostile file examined inside anyone's working conversations.

Skill and plugin scanning already keeps that examination apart. The feature checks third-party skills and plugins for malicious content when someone uploads or edits them, and it processes their contents in a secure, isolated environment separate from normal Claude sessions. It is available on Enterprise plans in Claude, Claude Cowork, and Enterprise plugin marketplaces, but not for organizations using customer-managed encryption keys (CMEK), zero data retention (ZDR), or HIPAA configurations.

If it's off, an Owner or Primary Owner opens Organization settings > Plugins & skills, selects the "Policy" tab, and turns on **Skill and plugin security scanning**.